**Pull request: put the fixed thinking budget back on the Claude Sonnet 4.6 pricing helper**

*Summary.* This change undoes the helper's earlier move to adaptive thinking on the Claude API. The service uses the Python SDK and stays on `claude-sonnet-4-6`.

*Terms for reviewers.* With adaptive thinking, `thinking.type` is `"adaptive"` and `output_config.effort` sets how deeply Claude thinks. With extended thinking, `thinking.type` is `"enabled"` and the budget is a fixed number in `budget_tokens`. Extended thinking is a deprecated setting for earlier models. Claude Sonnet 4.6 and Claude Opus 4.6 still accept it, which makes this revert possible.

*Current call:*

```python
response = client.messages.create(
    model="claude-sonnet-4-6",
    max_tokens=16000,
    thinking={"type": "adaptive"},
    output_config={"effort": "high"},
    messages=[{"role": "user", "content": prompt}],
)
```

*Call after this change:*

```python
response = client.messages.create(
    model="claude-sonnet-4-6",
    max_tokens=16000,
    thinking={"type": "enabled", "budget_tokens": 10000},
    messages=[{"role": "user", "content": prompt}],
)
```

*When the switch is applied.* A rollback on Claude Sonnet 4.6 or Claude Opus 4.6 restores the budget between turns, so an open conversation picks up the new setting only after the current assistant turn has finished.

*Expected effect on caching.* The first request that carries the restored budget misses the prompt cache. Thinking settings form part of the cached prompt, so a request with `"enabled"` and a budget doesn't match what was cached under `"adaptive"`. The earlier migration to adaptive thinking produced a miss for the same reason.

*Limit of this change.* The new call must not be reused with a Claude 4.7 or later model, because those models return a 400 error for `"enabled"`.